# Who does what when a Claude Enterprise MCP tunnel gets its first tool call

Testing an MCP tunnel in Claude Enterprise involves two places, claude.ai and the Linux host that runs the tunnel stack with Docker Compose. These questions cover both.

**Who makes the test call?**

A member of the organization makes it. Each MCP server behind the tunnel has one custom connector, which an Owner added earlier. The member looks up that connector in their own connector settings in claude.ai and clicks **Connect** to sign in. After that, the member asks Claude to use one of the tools that the connector offers.

**What does the engineer do meanwhile?**

The engineer reads the log of `mcp-proxy`, the stack's proxy, with this command:

```bash
docker compose logs --since 2m mcp-proxy | grep "request completed"
```

**Why does timing matter?**

The `--since 2m` option limits the output to the last 2 minutes of the log. The engineer has to run the command within 2 minutes of the tool call, or the call's line falls outside the window.

**Several lines came back. Which one belongs to the connector under test?**

The `request_host` field holds the connector's hostname. For a connector whose URL is `https://docs.abc123.tunnel.anthropic.com/mcp`, the engineer looks for `docs.abc123.tunnel.anthropic.com` in that field. The `status` field on the same line is the response that the MCP server gave.

**A line shows `401`. Has something broken?**

A `401` that was logged before the member signed in to the connector is normal and needs no fix. The line that decides the test is the one logged at the time of the tool call. If that line carries `401`, the exception doesn't apply, and the engineer has to find where the request failed.